"Hosted on Azure" and "Hosted on Anthropic" are the two hosting options for Claude models in Microsoft Foundry. Anthropic operates the service in both cases. What separates them is the infrastructure on which inference runs: Azure's for the first option and Anthropic's for the second. The developer picks one while configuring a deployment, which is the model instance that API calls are sent to.